A holding company is consolidating its accounts, and Viktor must shift its entire Slack Enterprise Grid from one Claude organization to another. He wants to tell department heads what will be lost.

The link he is moving is Claude Tag's Grid-wide pairing, which lets `@Claude` run across the Grid under one Claude organization. A Grid pairs with only one Claude organization at a time, so an Owner in the organization that holds the pairing has to disconnect the Grid first. Disconnecting deletes Claude-side data for every workspace that the Grid-wide pairing covered. Messages Claude already posted stay in Slack. After the disconnect, an Owner in the new organization can pair the Grid with an `enterprise_` code, which a Slack Org Owner or Org Admin gets by sending `@Claude connect`.